Members of a book club find it awkward to type the bot's full handle in their group chat. They would rather start a message with "hey claude" and have it answer.

In a group with `requireMention: true`, the Telegram plugin for Claude Code is triggered by any of three things: a structured `@botusername` mention, a reply to one of the bot's messages, or a match against any regular expression in `mentionPatterns`. The organizer sets those patterns as a JSON array:

```
/telegram:access set mentionPatterns '["^hey claude\\b", "\\bassistant\\b"]'
```

The first pattern matches messages that begin with "hey claude", and the second matches the word "assistant". Telegram's default privacy mode delivers only @mentions and replies from groups, and it is disabled through @BotFather with `/setprivacy`.